**Does the Task 2 quality check in the initiating-coverage skill cover circular references and broken links?**

Yes. Step 9 (Quality Check) of Task 2 (Financial Modeling), part of the initiating-coverage skill in Anthropic's anthropics/financial-services repository, has ten items, and the last five cover those problems. Item 6 tells Claude to verify there are no circular references, which Excel will flag. Item 7 is a search for hardcoded numbers in projections, and item 8 verifies that all cross-sheet links work. In item 9 Claude tests that revenue totals tie across all tabs, and item 10 is a review of formatting and presentation.